**How Claude Managed Agents keeps vaulted credentials out of the sandbox**

In Claude Managed Agents, a vault is a store for credentials that Anthropic manages on your behalf, and the sandbox is the container where the agent's code runs. The two are separated on purpose. A vaulted credential is never placed in the sandbox. Anthropic-side proxies add it after a request has already left, so code inside the sandbox, including anything the agent writes itself, cannot read the secret even if the agent falls victim to prompt injection.

Three kinds of traffic receive credentials this way:

- **MCP tool calls** travel through an Anthropic-side proxy, which fetches the matching credential from the vault and adds it to the outbound request.
- **Git operations on attached GitHub repositories**, namely `git pull`, `git push` and GitHub REST calls, pass through a git proxy. That proxy injects the `authorization_token` of the `github_repository` resource in the same manner.
- **Environment-variable credentials** (type `environment_variable`) are visible in the sandbox only as an opaque placeholder. The real value replaces the placeholder at egress, meaning the point where the request exits, and only when the request goes to one of the credential's allowed hosts.

The boundary has one stated exception: a remote service can send the secret back. Responses reach the sandbox unredacted, so an endpoint that echoes request headers would return the injected credential in a form the agent's code can read. The proxies protect the outbound direction and do not scrub what comes back, which is why you should allow only hosts you trust.